**I added an OpenTelemetry destination for the Claude API. How do I confirm that real traffic is producing spans?**

Generate activity in a workspace that the destination covers: send a Messages API request from playground or your application, or start a Managed Agents session there.

Next, open the OpenTelemetry settings page in the Console and look at the destination's **Delivery** column. You want **Healthy**, which may need about a minute to appear. Should it read **Failing**, hover over the value to see the last error.

Finally, search your observability platform with this filter to find the request's spans:

```
service.name = claude-platform
```